Marta runs a local MCP server as a subprocess and watches three things at once. Every message comes out of the same stdout, and her client keeps handing alerts to the wrong handler because it guesses from the payload.

Guessing is unnecessary under the MCP Events extension (SEP-3415, created 2026-10-05). Each push subscription is an `events/stream` request with its own JSON-RPC `id`, and every `notifications/events/*` message repeats that `id` in `params._meta["io.modelcontextprotocol/subscriptionId"]`. This is the correlation key that the core protocol defines for subscription streams.

```json
{"jsonrpc":"2.0","method":"notifications/events/heartbeat","params":{"cursor":"historyId_99850","_meta":{"io.modelcontextprotocol/subscriptionId":1}}}
```

The heartbeat above belongs to the stream opened with `"id": 1`. Marta keeps a table from request `id` to handler and looks up the key on each notification. Routing this way matters most on stdio, where concurrent streams share one output.